**Q: Someone moved everyone in our Claude organization to the same seat tier. The Compliance API shows the new tier but no previous one. Is that a bug?**

That behavior is expected. In `GET /v1/compliance/activities`, this action appears as a `members_bulk_seat_tier_assignment` entry in the `updates` array of a `claude_organization_settings_updated` activity, and it means all organization members were assigned one seat tier. `current_value` is a string naming that tier, and `member_count` is the number of members whose tier was changed. Both fields are optional and nullable.

`previous_value` is not populated for this update type. Members may have held different seat tiers before the bulk assignment, so no single earlier value describes them all.